**Our tickets look like PROJ-1234. What do I paste into Claude Code settings so each one links to our tracker, and what will I see?**

Add this to your user settings (managed settings also work), replacing the example host with your tracker's:

```json
{
  "footerLinksRegexes": [
    {
      "type": "regex",
      "pattern": "\\b(?<key>PROJ-\\d+)\\b",
      "url": "https://issues.example.com/browse/{key}",
      "label": "{key}"
    }
  ]
}
```

The pattern captures the issue key in a named group called `key`, which fills the `{key}` placeholder in both the URL and the label. Once `PROJ-1234` turns up in a tool result or in Claude's reply, Claude Code renders a badge reading `PROJ-1234` in the footer under the input box. With the example host, it links to `https://issues.example.com/browse/PROJ-1234`.